**Anthropic retains nothing when we use Claude on Amazon Bedrock, so the same goes after a switch to Claude Platform on AWS, right?**

Don't assume that. Zero Data Retention (ZDR) is opt-in on Claude Platform on AWS, so a migrated workload doesn't get it by default. It follows the first-party Claude API policy, and you request it through your Anthropic account representative.

Before moving production workloads that depend on data-retention guarantees, confirm two things: that ZDR is enabled for your organization, and that it applies to the models you use. The second check matters because Covered Models, including Claude Opus 5.6, require 30-day data retention unless your organization qualifies to use them under ZDR. Your account representative can tell you whether you qualify.